**`forceLoginOrgUUID` and other organizations' console configurations**

`forceLoginOrgUUID`, set to your Claude organization's ID in a device's managed profile, makes Claude Desktop 2.37337.0 or later ignore the Enterprise Admin Console configuration of every other organization. Devices that are already on your organization's configuration remain on it. When the same profile also sets an inference provider, the device runs on that provider unless a user signs in with a claude.ai account.